Before approving auto mode for his team, a security-minded tech lead asks a pointed question: if Claude Code hands part of a job to a helper agent, could that helper ask for an action that would otherwise be blocked, with nothing reviewing the request?

Such a gap once existed, and Claude Code 2.1.178 (June 15, 2026) closed it. The helpers are called subagents, and the component that reviews actions in auto mode is the classifier. From that release on, the classifier evaluated each subagent spawn before the subagent launched. Previously, a subagent could request a blocked action without review.

His practical step is to confirm versions. Each developer who uses auto mode runs `claude --version` and checks for 2.1.178 or newer, since older installations don't evaluate subagent spawns before launch.